Nadia, a product manager for a contract-management tool, wants her Claude directory listing to tell buyers that their staff can be connected without individual consent screens. That is the **Auto-connect** label, shown on listings marked as supporting Enterprise Managed Auth, which is available on Claude Team and Enterprise plans. Anthropic marks only Verified listings as supporting it, so her listing has to be Verified.

Before her team declares support, she confirms three points. Every pre-launch test case passes for each kind of identity assertion the server accepts, whether issued by the customer's identity provider, by Claude, or both. The product's admin settings let a customer's administrator set trusted issuers. Finally, both the directory listing and the setup documentation are published.